**Twenty tools in four groups**

Three create tools, seven get tools, seven search tools, and three update tools add up to 20. The get and search groups together account for 14 of them, with names such as `get_visit` and `search_quotes`, while create and update make up the remaining six, including `create_property` and `update_client`. That is the breakdown of the tools shown on the Claude marketplace listing for the Jobber plugin.